**Self-managed tiers** are the seat tiers that a Claude for government organization creates for itself. Like any seat tier, each one defines which Claude models its users may access and how much they may spend in a given period. A self-managed tier can be used only by the organization that created it. It carries no seat limit unless one is set.